**When my app gets tired of waiting on Claude and bails, is that the same exception as "couldn't connect"?**

It depends on the SDK language. A client timeout, meaning the SDK stopped waiting, has its own class: `APITimeoutError` in Python and `APIConnectionTimeoutError` in TypeScript. In both, `APIConnectionError` covers every connection failure before a response arrives, and that includes the timeout. Catch the timeout class first if you want to tell the two apart.

C# keeps them separate. A connection failure before a response arrives raises `AnthropicIOException`, while a client timeout raises .NET's own `TaskCanceledException` from `System.Threading.Tasks`, so you need a handler for each. Don't confuse a client timeout with a 504 `timeout_error`, which is a response that the Claude API sends.